Aisha's proposals at a real estate portal tend to stall twice. In the design crit, the team's review session, someone says they simply prefer the other option. Afterward she discovers a team she should have consulted earlier.

Two requests in a pattern consistency audit prompt in Claude Cowork address these problems. The audit has Claude find existing surfaces that use a similar pattern, and Aisha adds that for each one Claude should "note which team owns it and how it performed (engagement or conversion if we have it)." Asking for the owner makes the audit double as her stakeholder list, since she'll need to talk to those teams either way. Asking how each surface performed turns Claude's recommendation from taste into evidence she can bring to the crit.